**Confirming SDK version 2.x for the knowledge wiki**

An older `anthropic` Python SDK already in an environment may still be the one in use after installing dependencies, so it is worth printing the version:

```bash
python3 -c "import anthropic; print(anthropic.__version__)"
```

Any result under 2.0 is corrected with `pip install -U "anthropic>=2.0.0,<3"`. That range, at least 2.0.0 and below 3, is the pin in the requirements file of the knowledge-wiki quickstart from anthropics/claude-quickstarts, whose normal install command is `pip install -r requirements.txt`.